**Taking a connector off an account or an organization**

Getting rid of a Claude connector follows one of two routes, depending on scope. When an organization on a Team or Enterprise plan no longer wants to offer the connector, the job belongs to an Owner, who does it in **Organization settings > Connectors**. When the goal is to take the linked service off your account, which goes beyond signing Claude out with **Disconnect**, open the connector's page, open its three-dot menu, and select **Remove**.